The PaperOffice plugin in the Claude marketplace lists three further groups of tasks for Claude. For editing, Claude can redact personal data and translate, convert, merge and compress PDFs. For reporting, it can get overviews of document volumes, due dates, finances and audit findings. For checking data, it can validate VAT IDs, addresses, email addresses and phone numbers.